**Handing a group to its new supervisor**

A regional director has retired from a medical supply company. Aisha, the executive assistant coordinating the handover, asks IT to see who leads the group in Zoom, add the successor and remove the retiree.

Team managers in the Zoom Revenue Accelerator API are handled at `/zra/team/{teamId}/team_managers`, where `{teamId}` identifies the team. The HTTP method decides the action:

```
GET    /zra/team/{teamId}/team_managers   ListTeamManagers
POST   /zra/team/{teamId}/team_managers   AssignTeamManagers
DELETE /zra/team/{teamId}/team_managers   UnassignTeamManagers
```

GET lists the managers, POST assigns them and DELETE unassigns them. Team members have a separate path ending in `team_members`. The Zoom plugin in `anthropics/knowledge-work-plugins` records these operation IDs in its Revenue Accelerator reference, gives `https://api.zoom.us/v2` as the base URL, and recommends checking API Hub for exact scopes.